An online hardware store shortens supplier product titles in nightly batches. After swapping Claude Opus 4.8 for Claude Fable 5.2, the team sees output token charges rise, and some titles come back cut off, though the request body never mentioned reasoning.

That omission is the cause. Claude Opus 4.8 leaves thinking off unless it is requested, while Claude Fable 5.2 runs a request with no `thinking` field using adaptive thinking. Thinking tokens are billed as output tokens, and `max_tokens` covers thinking and response text together, so a limit sized for a short title can run out.

The team should review every workload that omitted `thinking`, revisit `max_tokens`, and lower `effort` where less thinking is wanted. Switching thinking off is not an option: `thinking: {type: "disabled"}` returns a 400 error on Claude Fable 5.2.